Helen, a management consultant, has months of captured calls spread over several client engagements. She wants them grouped by client, and she asks whether the notetaker she is connecting to Claude offers any way to organize meetings or only to look them up.

Read AI, an AI meeting notetaker listed in the Claude marketplace, includes nine folder tools among the 15 tools that its listing names:

```
get_folder
list_folders
list_folder_items
create_folder
update_folder
delete_folder
share_folder
add_folder_items
remove_folder_items
```

Six of the names refer to folders themselves: get, list, create, update, delete and share. The remaining three, `list_folder_items`, `add_folder_items` and `remove_folder_items`, refer to the items inside a folder. Helen needs a Read AI account, on a free or paid plan, to use these tools in Claude.